# Decision guide: which setting to reach for in the Claude Agent SDK for TypeScript

Versions 0.3.219 and 0.3.224 of the Claude Agent SDK for TypeScript added several settings. Match the need to the name.

| Need | Setting | Added in |
|---|---|---|
| Install a plugin from a zip over HTTPS | `source: 'archive'` with `url` and optional `sha256` | 0.3.224 |
| Mask credentials in the sandbox | `decode: 'jwt'` with `maskClaims`; `extract` and `onExtractNoMatch` on `envVars` | 0.3.224 |
| Re-sign with AWS SigV4 under sandbox credential masking | `awsPairs` and `sigv4` | 0.3.224 |
| Deny hosts outside the allowlist in sandboxed commands | `sandbox.network.strictAllowlist` | 0.3.219 |
| Set a size guideline for dynamic workflows | `workflowSizeGuideline` | 0.3.219 |
| Configure cross-session messaging | `crossSessionInbound` and `dialogExpiry` | 0.3.224 |

The two 0.3.219 settings differ in strength. `sandbox.network.strictAllowlist` denies non-allowlisted hosts deterministically, whereas `workflowSizeGuideline` is advisory.

The archive entry is a variant of the plugin config in `Settings`. It takes a `url`, and `sha256` can be left out.

Cross-session messaging covers messages that one session sends to another. With 0.3.224, a message addressed to a session running with bypassed permissions was held for the user's approval, and messages to other sessions were auto-delivered. To recognise a notification that a cross-session `SendMessage` raised, check for `subkind: 'peer-send-message'`, which the same release added to the `task-notification` member of `SDKMessageOrigin`.